**Laying out price per share against WACC and terminal growth**

How a per-share discounted cash flow (DCF) value changes with two inputs is shown as a grid in Anthropic's initiating-coverage skill (equity-research plugin, `anthropics/financial-services` repository). WACC, the weighted average cost of capital, runs down the y-axis, and the terminal growth rate runs across the x-axis. A pandas DataFrame carries the matrix with that same orientation, plotted on a figure of 8 by 6. Task 4 numbers this chart 28 and writes it to `chart_28_dcf_sensitivity_heatmap.png`.

```python
ax.set_xlabel('Terminal Growth Rate', fontsize=12, fontweight='bold')
ax.set_ylabel('WACC', fontsize=12, fontweight='bold')
ax.set_title('Figure 28 - DCF Sensitivity Analysis ($/share)',
             fontsize=14, fontweight='bold', pad=20)
```